**Code review skipped: PR Steward's own push** appears as the title of the **Claude Code Review** check run when Claude Code's Code Review feature left a push unreviewed. The reason is an organization choice: your organization decided to skip Code Review on pushes made by PR Steward. To have the pull request reviewed anyway, comment `@claude review` on it.